Questions such as today's weather in New York need information newer than a model's training data. With Anthropic's Python SDK, a developer gives Claude that access by passing one extra entry through the `tools` argument of `client.messages.create`:

```python
client = anthropic.Anthropic()

response = client.messages.create(
    model="claude-opus-5-6",
    max_tokens=4096,
    messages=[{"role": "user", "content": "What's the weather in NYC?"}],
    tools=[{"type": "web_search_20250305", "name": "web_search", "max_uses": 5}],
)
```

The entry has a versioned `type`, the name `web_search`, and here a limit of five searches. It is the Messages API definition of the web search tool.